# flow.json and parameter_metadata.json compared

The `sim_finalize.md` prompt of the Clinical Trial Forecast skill, in Anthropic's `anthropics/life-sciences` repository, asks Claude for two files that document an accepted trial simulation, `simulate.py`, from different angles. `flow.json` describes what the model does in sequence, and `parameter_metadata.json` describes the values that it uses.

| | `flow.json` | `parameter_metadata.json` |
|---|---|---|
| Shape | `{"stages": [...]}`, an ordered list | `{ "<param_id>": {...} }` |
| Size | Typically 8-14 stages | Every entry of `params.json` (parameters, failure modes, scenarios, design constants) and every numeric constant hard-coded in `simulate.py` that affects the result |
| Naming | `id`, `label` (at most 4 words), `sublabel` (at most 10 words) | `display_name` |
| Description | 2-4 plain-language sentences | 1-3 sentences |
| Category | "input", "transform", "trial", "analysis" or "output" | A short group name such as "Control arm" |
| Quantitative content | `math_detail`: exact equations or sampling rule in LaTeX-style text | `type`, `distribution` as implemented, `base_value`, `low` and `high` (90% interval or admissible range) |
| Links | `params_used`, and `code_ref` naming functions in `simulate.py` | `code_ref` |

Three further fields belong to the parameter file alone. PTS below means the simulated probability that the trial succeeds. `is_key` is true for the 8-15 parameters that move PTS most or that embody the main judgement calls. `evidence` holds 1-6 `{source, finding, citation}` objects drawn from the `basis`/`sources` of `params.json`, with citation strings copied exactly. `sensitivity` gives PTS with the parameter at its 10th and 90th percentile, read from the tornado in `results.json` where available and otherwise null.

Before writing `finalize_log.txt`, Claude checks both files: no parameter id from `params.json` may be missing from `parameter_metadata.json`, and each stage's `params_used` must exist. Any model run behind these files that may exceed 4 minutes goes in the background with `bg.py`.